`main.log`, found in a zip file of Claude Desktop's logs, shows whether Desktop read the proxy variables deployed in Claude Code's managed settings for local sessions. Search it for this text:

```text
env from Claude Code managed settings
```

The matching line gives the names of your variables after the word `set`. When no such line appears, check Desktop's version (v1.44121.0 or later is required) and check that your policy reached the computer.